A shared HTTP wrapper that appends a query string to every URL, or one that forgets the version header, will see 400 errors when it reads Security posture results from the Compliance API on Claude Platform. Both mistakes lead to that same status code. The fix is to call `/v1/compliance/organizations/{organization_id}/security_posture` with nothing after the path, because the endpoint rejects all query parameters, and to include the required header, `anthropic-version`.